The sanity bound on a Claude prompt-caching estimate comes from Anthropic's published results for agent loops. At high cache hit rates, those runs show a several-fold reduction in cost. Current figures are kept on the Cost Optimization page and should be read there. After computing a caching ceiling for a specific Claude API workload, the estimator compares it with this range. The published range is directional, so it checks plausibility and does not guarantee a result.